Owen runs a small landscaping business and asked Claude for a home screen panel showing his latest emails from an app he connected. One morning a supplier's message appeared there with a bank account number in its text, which he had expected to be hidden.

The panel is a widget made with Claude for Android, a beta feature on the Pro, Max, and Ultra plans. Claude is told not to show passwords or bank, card, or government ID numbers in a widget. That instruction isn't a guarantee for content from elsewhere: text from a connected app (a connector) can still show one.

If Owen wants less on display, he can ask Claude to change the widget in the chat where he made it, or use the Tell Claude what to change box on the widget's page.